**`UserPromptExpansion` JSON output layout (Claude Code)**

The JSON printed by a `UserPromptExpansion` hook in Claude Code has two levels. This hook runs when a user-typed command expands into a prompt. The `decision` and `reason` fields sit at the top level of the object, while `additionalContext` goes inside `hookSpecificOutput`, next to `hookEventName`.

```json
{
  "decision": "block",
  "reason": "This slash command is not available",
  "hookSpecificOutput": {
    "hookEventName": "UserPromptExpansion",
    "additionalContext": "Additional context for this expansion"
  }
}
```